**We never set sampling options. Does moving to `2026-10-21` shift anything for us?**

Our Claude API calls on `2023-06-01` send a model, `max_tokens`, and messages. I'm worried the new version picks different randomness behind the scenes.

**Answer:** Sampling stays the same for you. A `2026-10-21` request uses the default values of `temperature`, `top_p`, and `top_k`, with `temperature` at 1.0. That is precisely how a `2023-06-01` request samples when it leaves the three out.

Claude 4.7 and later models already accept only the defaults, so they sample as before in any case. A difference shows up only where a request sent a non-default value to a model that accepts one, such as Claude Sonnet 4.6.